# How to Check Network and Infrastructure Readiness for Claude Desktop on 3P

Use these steps before deploying Claude Desktop on 3P (the Claude desktop app on a third-party inference provider) by MDM, a bootstrap server, or an in-house tool.

1. **Review hosts for MDM delivery.** A device configured by MDM profile fetches no configuration from `api.anthropic.com`, and its user needs no Anthropic account to sign in. Other features can still use that host, so check before blocking it.

2. **Agree on MDM turnaround.** Each settings change requires pushing an updated profile, and groups with different settings need separate profiles. If another team operates MDM, settle with them how fast a profile can ship.

3. **Make a bootstrap server redundant.** Your organization hosts and runs it. An app that launches while the server is unreachable has no inference provider until the server comes back. Spread it over multiple replicas or regions.

4. **Account for an in-house delivery tool.** Building one means maintaining and versioning it. Settings that it writes to the local configuration file are editable by users.

5. **Find out whether the proxy requires sign-in.** Claude Desktop cannot prompt for proxy credentials. With NTLM or similar sign-in, allow extra time for web search testing. Each device may need a local forwarding proxy that authenticates to yours, or you can host a remote MCP (Model Context Protocol) search server.

6. **Verify the telemetry receiver.** The app's OpenTelemetry export needs a receiver that takes OTLP over HTTP as protobuf and as JSON. For a monitoring platform limited to its own format, run an OpenTelemetry Collector that forwards to it.